**The redirect URI that Mac members need for brokered sign-in**

Members on a Mac who connect Claude Desktop to Microsoft 365 through brokered sign-in, where the operating system's account picker handles the Microsoft work account, depend on one registered redirect URI:

```
msauth.com.anthropic.claudefordesktop://auth
```

It must be listed under **Mobile and desktop applications** in the Entra application registered for the Claude for Government Microsoft 365 connector. With no such URI registered for macOS, Microsoft Entra stops the sign-in and returns error `AADSTS900971`. Adding the URI under that platform is the fix.